A small travel agency wants an assistant that checks ferry timetables on operator websites that offer no API. The developer has a browser running on her own server and has been copying page text into prompts by hand, one page at a time.

The browser use tool on the Claude API covers this job. It lets Claude drive a browser, deciding where to navigate, what to read and what to click. It is a client-side tool, which means the developer's application runs the browser and carries out the actions. Claude requests an action as a tool call, the application executes it in its own browser, and the application sends the result back in the next message.

She therefore keeps her server's browser and adds the tool to the request's `tools` list:

```json
{"type": "browser_toolset_20260801"}
```